**Our security team is halfway through assessing Cowork in the cloud. Does the new unified Claude experience mean they have to scrap that and start over?**

No, that work carries over. The new unified Claude experience, shown to Enterprise admins as Chat and Cowork unified, starts every conversation as a chat and moves into a Cowork cloud session when a task needs agentic work such as running code or handling files. Most teams therefore review two components they already know: Claude chat and Cowork in the cloud. A review of Cowork in the cloud that's already underway counts toward this one. Completing the security review comes before the pilot in the recommended rollout.